A surgeon leading one site of a device trial has already told the sponsor about a departure from the study plan. He asks whether the board that reviews the study must also hear about it, and who is supposed to know that board's rules.

The customizable example text in section 10.1.10 of FDA-Clinical-Protocol-Template.md, an asset of the clinical-trial-protocol skill in Anthropic's anthropics/healthcare repository, covers both questions. Protocol deviations must be sent to the reviewing Institutional Review Board (IRB) per its policies. The site investigator is responsible for knowing and adhering to the reviewing IRB's requirements, so under this wording the duty is the surgeon's own. The example closes by saying that further details about handling protocol deviations will be included in the Manual of Procedures (MOP), which is where he would look for the working steps.